**Locating peaks, coverage tracks, VCFs and BAMs after an nf-core run**

Peak calls are found in `results/macs2/narrowPeak/` and coverage tracks in `results/bwa/mergedLibrary/bigwig/` when the run was an ATAC-seq analysis with nf-core atacseq. After variant calling on WGS/WES data with nf-core sarek, the VCF files are under `results/variant_calling/*/`, while the BAM files are under `results/preprocessing/recalibrated/`. Step 6 of the nextflow-development skill (bio-research plugin, Anthropic's knowledge-work-plugins repository) gives these four directories.